"Naming and output paths", section 4 of the run1-toml Translation Rulebook in anthropics/code-migration-kit-with-claude-code, says where each file of Python's toml 0.10.2 lands in TypeScript:

```
toml/<name>.py -> src/<name>.ts
toml/__init__.py -> src/index.ts
```

All function, class, method and parameter names are preserved exactly, snake_case included, and no renames are allowed. The rulebook's stated reason is "Parity debugging beats TS style."